If a computer's managed `statusLine`, `agent`, `skillOverrides`, `permissions.allow`, or default permission mode loses effect as soon as a developer signs in to an Enterprise Admin Console organization, check the Claude Code version. The managed `allowedMcpServers` list can lapse the same way when `allowManagedMcpServersOnly` isn't also set on the computer. This is how Claude Code behaves in releases earlier than 2.1.337.